**Trust check for project-level Agent Skills**

A trust check is a gate that an Agent Skills client, meaning an agent or development tool that loads skills, should consider placing in front of project-level skills. With the gate in place, those skills load only if the user has marked the project folder as trusted. The reason is their origin: project-level skills come from the repository being worked on, and that repository may be untrusted, as with a freshly cloned open-source project. The check stops such a repository from silently injecting instructions into the agent's context.